A core facility manager, Graham, has fallen into asking Claude "which one should I pick?" and going with whatever it says. When a colleague asks why he chose one sequencing kit over another, he realizes he cannot explain the reasoning, because the AI did the choosing.

Lesson 19 of the Claude Academy course AI Fluency for Scientists (beta), titled "Use AI to model decisions, not to decide," takes 5 minutes and targets this habit. It teaches that when you face a choice, you should have the AI model the decision instead of making it. Claude lays out the criteria, weights and scores behind a recommendation, and the person decides. Graham still puts Claude to work on the analysis, but he stays in control of the choice and can explain it.